**Limits on a thinking budget for Claude models before Opus 4.6 and Sonnet 4.6**

At least 1024, and strictly below `max_tokens`: these two bounds apply to the thinking budget on older Claude models, meaning those that precede Opus 4.6 and Sonnet 4.6. With `max_tokens` at 16000, for example, a budget of 16000 is too high and 1000 is too low. The budget goes in `budget_tokens`, and the Messages API request enables extended thinking as `"thinking": {"type": "enabled", "budget_tokens": N}`.